**Our auth layer lowercases every external ID and splits off any prefix before storing it. Fine for Claude logins too?**

Turn both steps off for this provider. The external ID in signing in with Claude (a Beta Service) is the `sub` claim of the ID token, the identifier for a person's Claude account within your OAuth app. It is case-sensitive, so lowercasing produces a different string from the one you were issued. It is also opaque, meaning your app shouldn't parse it or read meaning into any part of it, which rules out splitting on a prefix. Keep the value exactly as it arrives, compare it exactly, and allow for a length of up to 255 ASCII characters.